**Locking down ingress on the box that answers Claude Enterprise Inference hooks. What CIDRs go in the rule?**

Two of them: `160.79.104.0/21` and `153.61.216.0/21`. When Anthropic calls your AI security server (the HTTPS service that returns allow or deny verdicts for Inference hooks), the traffic originates from one of those blocks. Both belong to the outbound IP ranges that Anthropic publishes.

Be careful when you look them up, because inbound ranges are listed on the same page. Those are the wrong ones for this rule, since they don't cover all of the addresses in the two blocks. Keep signature verification running behind the firewall as well, because the allowlist doesn't replace it.